A DevOps engineer's sandboxed agent fails whenever it tries to start a test container, and the quick fix appears to be letting it talk to the local container service. In Anthropic Sandbox Runtime (srt), that fix would go through `allowUnixSockets`, the setting that opens access to Unix sockets, which are local channels for communication between processes. This setting can inadvertently grant access to powerful system services, and that access could lead to sandbox bypasses. His case is the example that the srt README gives: allowing `/var/run/docker.sock` would effectively grant access to the host system through exploitation of the Docker socket. Users are encouraged to consider carefully any Unix socket that they let through the sandbox, so he examines what service sits behind each path before allowing it.